**Q: Why are the webhook demos' agent and environment files tucked away in `webhook-demo/`? Couldn't I just run `ant apply` from the parent folder?**

Two behaviors of `ant apply` rule that out in the Claude Managed Agents `self-hosted-sandboxes` directory of Anthropic's claude-quickstarts repository. First, `ant apply` walks the directory it is given, so running it in the parent would also create the resources of the four poller demos. Second, it writes `claude-lock.json`, the file that records resource IDs, beside the first directory it is run from, and it finds that file again from any directory below. A lockfile in the parent would therefore capture the poller demos' IDs in a place where their `start.sh` does not look.